72 hours is how long Claude Code on the web keeps retrying a routine, skipping the run, while its owner's GitHub connection is missing; before release 2.1.274, the first failed check switched the routine off. That release also let users diff a cloud session's changes against any branch, where only the base branch had been possible. The control for this in the diff view is a branch picker labeled "Compare against".